**We haven't settled on a language for the service that will execute tool calls in our self-hosted Claude Managed Agents environment. Does the choice limit us?**

It does. In a `self_hosted` environment, your worker polls Anthropic's work queue and runs the agent's tools on your infrastructure. The ready-made pieces for that job, `EnvironmentWorker` and the poller, exist in the Python, TypeScript and Go SDKs only. The Java, Ruby, PHP, C# and Rust SDKs don't include them. If your stack is one of those five, write the worker in Python, TypeScript or Go, or run the `ant` CLI worker (`ant beta:worker poll`).

One platform is excluded from both routes. On Claude Models on Google Cloud (Anthropic managed), neither the SDK helpers nor the `ant` CLI worker is supported, and you write the worker yourself.